**Four arrivals at one callback: short cases from connector sign-up with Claude**

An invoicing product lets people sign up while they add its connector in Claude, using signing in with Claude (a beta service that might not suit production use). Its authorization server saves Claude's authorization request, sends the person to `auth.claude.com`, and identifies them on return by `sub`, then by email address.

**Case 1: Priya already has an account.** Her email address matches an existing account, and she must log in to that account first. The server keeps Claude's request and asks for a new login. When she logs in to the matching account, the server links it and moves on to the permission screen, where she can allow Claude access. Had she logged in to a different account, the server wouldn't link it.

**Case 2: Tomás uses a shared browser.** A colleague was logged in, and the product chose to treat that session as logged out. Tomás signs in with Claude as himself. The product decides which account to use, logs him in to it, and names it on the permission screen. His `sub` isn't stored on the colleague's account that the browser was already logged in to.

**Case 3: An unknown `state` arrives.** It matches no saved Claude request and no flow that the product started. The browser goes to an error page on the product's own site, not to Claude's `redirect_uri`. A missing or wrong `iss` is handled the same way.

**Case 4: Lena steps away.** She clicks allow 40 minutes after the request was saved. Claude refuses a redirect once the saved request is more than 30 minutes old, so the server doesn't send one and asks her to connect again from Claude.